**Shortest PHP snippet that sends Claude a prompt and prints the reply?**

With the Anthropic PHP SDK, you create a client, call `messages->create`, and then pull the text block out of the response:

```php
use Anthropic\Messages\Model;

$client = new Client();

$message = $client->messages->create(
    maxTokens: 1024,
    messages: [['role' => 'user', 'content' => 'Hello, Claude']],
    model: Model::CLAUDE_OPUS_5_6,
);

$textBlock = array_find($message->content, static fn ($block): bool => $block instanceof \Anthropic\Messages\TextBlock);
echo $textBlock?->text;
```

`Model` here is `Anthropic\Messages\Model`, and the constant selects Claude Opus 5.6. The reply text is not `$message->content` itself. That property holds content blocks, so `array_find` searches them for an instance of `\Anthropic\Messages\TextBlock`, and the text is read from that block's `text` property. The nullsafe operator `?->` covers the case in which no text block is found.